**Shaping Claude API error responses in `ant`**

A script may want errors from the Claude API in a particular form, or may want only part of the error. The `ant` CLI handles error responses with a dedicated pair of global flags. To set how an error is printed, as `--format` does for other output, pass `--format-error`. To narrow or restructure an error with a GJSON path, as `--transform` does, pass `--transform-error`.

```bash
ant models list --format jsonl --format-error json
```